Approvers deciding on an agent look at how accuracy is measured (with sampling coverage and regression testing), which critical errors are ruled out, and where human checkpoints guard high-risk or irreversible actions. They also consider entitlements, meaning read access, write access, and human-only areas; how the agent is triggered, where its output appears, and how users escalate or override it; and leading and lagging business metrics with their baselines. Anthropic's forward deployed engineers gather all of this in their playbook under the name acceptance criteria.